`chunked signing (<mode>) is not supported through the proxy` is the reason text that Claude Tag returns when Agent Proxy can't sign an S3 upload on a federated AWS connection because the client signs the chunks one by one. The AWS CLI and SDKs do that only when payload signing is turned on for the profile. Agent Proxy does sign the uploads they send by default, including an upload sent in chunks with a checksum trailer.